# How to Install the srt Windows Sandbox with Profile Read Access

Installing the Windows (alpha) sandbox of Anthropic Sandbox Runtime (`srt`) makes part of your user profile readable to sandboxed commands: tool directories such as `AppData\Local\Programs`, `AppData\Roaming\npm`, `go` and `.nuget`, plus package managers' configuration files. Documents, desktop, downloads, projects and other applications' `AppData` data stay unreadable, and a list of credential stores is denied outright.

**1. Run the install.** Use `windows-install`, `installWindowsSandbox()` or `installWindowsSandboxAsync()`:

```typescript
const r = await installWindowsSandboxAsync({
  srtWin,
  profileExclude: ['.myapp'], // extra paths to keep unreadable
  onProfileGrantProgress: line => console.error(line), // "12/57 top-level item(s) done"
  profileGrantTimeoutMs: 30 * 60_000, // the default
})
```

The access is a grant kept on disk. It is applied right after the elevated step, without elevation, by and for the user whose process called the install, even when a different administrator account answered the elevation prompt.

**2. Adjust the options.** `profileInclude` (`--profile-include <path>`, repeatable) adds directories to the readable list. `onProfileGrantStart` receives one line, from `windowsProfileGrantNotice()`, describing what is about to become readable. `skipProfileGrant: true` installs with no grant.

**3. Check the result.** `r.profileGrant` is either `{ applied: true, userSid, result }` or `{ applied: false, reason }`.

**4. Handle errors.** A grant that fails or times out makes the install throw `profile_grant_failed`. The sandbox account and network filters are installed and the grant is recorded as incomplete. The next `initialize()` finishes it, as does another install or `grantWindowsProfileRead()`, while `forgetWindowsProfileRead()` stops it instead. If the grant was never attempted because sandbox sessions or commands are running, the error is `profile_grant_blocked_by_session`. If another profile operation is running, it is `profile_operation_in_progress`. In both cases the account and filters are installed, nothing was written, and an earlier grant remains current.